The iOS and Android repositories of a birdwatching app each contain a `release-process` instruction folder, and one session needs to mount both. The developer is about to rename one folder, fearing it will overwrite the other. Claude Managed Agents (beta) keeps both. These folders are repository skills, discovered at `.claude/skills/<skill-name>/SKILL.md` when a session in a cloud sandbox mounts a `github_repository` resource.

If a repository skill shares its name with a skill from another mounted repository, both are available, and the agent receives each with its own path. The same holds when the name matches a skill attached through the agent's `skills` array, the list of pre-built Anthropic skills and uploaded custom skills set when creating an agent. Repository skills work alongside attached ones, so an attached `xlsx` skill stays usable. Both repositories should be trusted, because their skills load without review.